The `iss` claim in a workload's JWT identifies the identity provider that issued it. In Workload Identity Federation for the Claude API, the workload presents this signed token to Anthropic in exchange for a short-lived access token. The provider is only half of the identity. The specific workload is identified by `sub` together with other claims. A GitHub Actions token, for example, carries `https://token.actions.githubusercontent.com` as its `iss` value, and its `sub` and remaining claims say which workload holds it.